**Is lowering effort on the Claude API another no-downside saving, like prompt caching?**

No. Prompt caching, trimming input and output tokens, tidying agent loops and batch processing lower the bill while leaving output quality alone, which is why they come first. Effort and budgets open the second group of levers, the tradeoffs: each one buys a lower cost by giving up some capability. Effort controls how much thinking and tool-call depth the model spends on a request, so turning it down can change which tasks succeed. Measure it on an eval (a set of sample tasks with an outcome check), change one thing at a time, and keep or revert each change based on the result. Judge by cost per completed task, since a cheaper failed attempt still bills its tokens and then the retry.